**Why the exception escaped the handler**

A developer protects only the line that reads the finished message, and the program still crashes on wholly unparseable tool JSON. With eager input streaming in the Claude API's Python SDK, the failure occurs earlier, during event iteration, so that handler is never reached. Lesser defects raise nothing and need validation. The fix is to move `except ValueError` outward so it covers the entire stream.

```python
def stream_turn():
    with client.messages.stream(
        model="claude-opus-5-6", max_tokens=64000, tools=tools, messages=messages
    ) as stream:
        for event in stream:  # ValueError is raised here
            pass
        return stream.get_final_message()

try:
    response = stream_turn()
except ValueError:
    response = None
```